To gather a reply in your own interface in place of Claude Code's prompt, take the tool's input from stdin, ask the person yourself, and send back the answer in `updatedInput` paired with `permissionDecision: "allow"`. The tool then executes with no prompt. This pattern serves `AskUserQuestion` and `ExitPlanMode` and is written as a `PreToolUse` hook. It can't bypass approval for an MCP tool whose server sets `_meta["anthropic/requiresUserInteraction"]`; that prompt remains whether or not the hook includes `updatedInput`.